**Pinned version or overrides object? A side-by-side comparison for Claude Managed Agents**

In Claude Managed Agents (beta, header `managed-agents-2026-04-01`), an agent is a versioned resource that determines how Claude behaves in a session: its model, system prompt, tools and MCP servers all come from the agent. A session is one running instance of that agent inside an environment. The `agent` field of the create request accepts a plain ID string, which selects the latest version, or one of two objects. The two objects look alike but answer different needs.

| | `type: "agent"` | `type: "agent_with_overrides"` |
| --- | --- | --- |
| Purpose | Run one exact saved version | Change parts of the configuration for one session |
| Version | The one you pin | `version` if given, otherwise the latest |
| Configuration used | As saved in that version | That version, with your `model`, `system`, `tools`, `mcp_servers` or `skills` applied on top |

Choose the pinned object when the behavior you want already exists as a version, for example while staging the rollout of a newer one. Choose the overrides object when the behavior you want has not been saved and does not need to be, such as a trial of another model or a single session that needs one more tool.

The two ideas combine. Adding `version` beside `id` in an overrides object fixes the baseline, so a trial keeps comparing against the same saved configuration even after the agent gains newer versions.

An overrides request writes nothing back to the agent. No version is created, the agent resource stays as it was, and other sessions that reference the same agent are unaffected. The change lives only in the session that the request created.